**Q: We're porting a chatbot from the Messages API to Claude Managed Agents. What changes in how we spot a refusal?**

Both the location and the comparison change. On the Messages API, a refusal is a 200 response with `stop_reason: "refusal"`, and that one field is what you test, rather than `content`, `category`, or `explanation`.

In Claude Managed Agents, the refusal ends the turn and is reported by the `session.status_idle` event. There you read one level deeper, at `stop_reason.type` and `stop_details.type`, and the turn counts as refused if either equals `refusal`. Comparing `stop_reason` directly to the string `"refusal"` is the Messages API pattern, so rewrite it during the port. Add null handling too, because `stop_details` is `null` on every Managed Agents turn that wasn't refused.